**Whose permissions does a Bedrock bearer token actually carry?**

*I'm new to AWS. I pictured the token as having its own permission set that I'd configure somewhere. Where do its rights come from when I call Claude?*

They come from an IAM identity, and which one depends on the type of bearer token (AWS's term is Amazon Bedrock API key). A short-term token has the permissions of the IAM identity that generated it. A long-term token has the permissions of the IAM user that it belongs to.

To call Claude in Amazon Bedrock on the `bedrock-mantle` endpoint, that identity needs two permissions, whichever token type you use:

```
bedrock-mantle:CallWithBearerToken
bedrock-mantle:CreateInference
```

So the grants go on the generating identity for a short-term token, or on the owning IAM user for a long-term one.